`github.com/anthropics/anthropic-sdk-go/v2` is the module path of the Anthropic Go SDK, which provides the client for Claude Managed Agents. Fetch it with `go get`:

```bash
go get github.com/anthropics/anthropic-sdk-go/v2
```

Importing that path gives the package `anthropic`, home of `anthropic.NewClient`. The subpackage ending in `/option` supplies client options such as `option.WithAPIKey`.

```go
import (
    "github.com/anthropics/anthropic-sdk-go/v2"
    "github.com/anthropics/anthropic-sdk-go/v2/option"
)
```